The Allo plugin for Claude lists three tools for threads and two for conversation items. On its Claude marketplace page they are named as follows:

```
allo_create_thread
allo_find_thread
allo_add_thread_comment
allo_get_conversation_item
allo_batch_get_conversation_items
```

The first three are the thread tools. The last two are the conversation item tools, one named in the singular and the other carrying the word "batch" with a plural ending.